"Why does my long-lived key work for some organization changes but not others?" asks the developer of a bike-share support bot, whose maintenance script fails only on requests that touch membership or security settings.

Those requests belong to a special class. In a Claude Console organization, the Admin API treats a request as a sensitive action when it can change who has access, weaken the organization's protections, or move its data. Inviting someone, replacing the IP allowlist and activating External Storage are examples. By default, no type of API key can perform them. They are sent with an access token that has the `org:admin` scope.

The reasoning concerns leaks. An access token is short-lived, so a copy that escapes does limited harm. The developer keeps the script's logic and switches its credential to an `org:admin` access token for these calls.